**A five-minute cutoff for stored plans**

Only the most recently modified Markdown file in `~/.claude/plans`, Claude's internal plan directory, is considered, and only if it changed within the last 5 minutes. A newest file that is 10 minutes old is ignored under the default, and a missing or empty directory likewise produces nothing. The cutoff is the `max_age_seconds` parameter (default 300) of `extract_plan_from_claude_dir`, defined in the September 2025 Claude Cookbook chief of staff notebook for collecting plan-mode output with the Python Claude Agent SDK.

```python
file_age = datetime.now().timestamp() - os.path.getmtime(most_recent)
if file_age > max_age_seconds:
    return None, None
```